A freight-tracking company runs on AWS and reaches Claude through Amazon Bedrock. While adding shipment summaries, a developer sees two similarly named Bedrock classes in auto-complete and has to pick one.

In the Anthropic Python SDK, the Bedrock endpoint decides the class. `AnthropicBedrockMantle` goes with the `bedrock-mantle` endpoint. `AnthropicBedrock` goes with the `InvokeModel` API on the `bedrock-runtime` endpoint. Installation is the same either way, since both need the `bedrock` extra:

```bash
pip install "anthropic[bedrock]"
```

If the company's setup targets `bedrock-mantle`, the import is:

```python
from anthropic import AnthropicBedrockMantle
```

If it calls `InvokeModel` on `bedrock-runtime`, the import is:

```python
from anthropic import AnthropicBedrock
```

Both classes are part of the base `anthropic` package, and the extra supplies their additional dependencies.